Results from searching the web or fetching pages take up tokens once they enter Claude's context window. To lower that token cost and improve performance, the Claude API can run code that filters the results first, before they get to the context. Both the web search tool and the web fetch tool have supported this since February 17, 2026, under the name dynamic filtering.